Analysts at a market research firm start using a new claude.ai project the moment an engagement is approved. The developer of the firm's intake workflow wants all of that spend booked to the right cost center and team.

Project tags do this in Claude Enterprise. Each tag pairs a key, the category, with a value, and the Admin API (beta) sets or changes them by key name. With the Python SDK and an Enterprise Admin API key that has `write:project_tags`:

```python
import anthropic

client = anthropic.Anthropic()

project_tags = client.beta.organization.apps.projects.tags.update(
    "claude_proj_01KGp4eZNug9ri4kE35RSppq",
    tags={"cost_code": "CC-4410", "team": "research"},
)
```

Order matters in the workflow. Reports count a tag only from the time that it's set, so usage from the days before tagging doesn't fall under the value. The tagging step should run before analysts begin work in the project.